**We reach Google APIs through a Private Service Connect endpoint under our own DNS name. Can that go in the self-hosted Agent Proxy's `gcp_access_token` entry?**

No. An entry with `identity: gcp_access_token` in the secrets file of Claude Code's self-hosted Agent Proxy should list Google's API hosts and nothing else, because the proxy refuses calls to any other host. A Private Service Connect endpoint under a DNS name of your own doesn't qualify as a Google API host.

Hosts like these do qualify:

```yaml
gcp-access:
  identity: gcp_access_token
  allowed_hosts: [storage.googleapis.com, bigquery.googleapis.com]
  scopes: [https://www.googleapis.com/auth/cloud-platform]
```

For requests to those hosts, the proxy creates an access token as its own Google Cloud identity and adds it.